A developer who says only "Meeting SDK isn't working" has given too little detail to diagnose. The partner-built Zoom plugin for Claude, which helps plan, build and debug Zoom integrations, handles that case with a list of questions to ask at the start. By the document's own description, it is the fastest way to get from such a vague question to an answer. Its title is "Meeting SDK Triage Intake (What to Ask First)", and it is published in the GitHub repository anthropics/knowledge-work-plugins.